# Event lookup tables for a Managed Agents async tools client

A Claude Managed Agents session created with `async_tools={"type": "enabled"}` might never go idle for a call that waits on the client, so a Python client decides what to do from each event as it arrives. These tables cover three groups of events.

## Calls

| Event | `allow` | `ask` | `deny` | Another value |
|---|---|---|---|---|
| `agent.custom_tool_use` | Run the tool | Confirm; run after the echoed allow | Nothing | Raise `RuntimeError`; don't run |
| `agent.tool_use` | Nothing | Confirm | Nothing | Nothing |
| `agent.mcp_tool_use` | Nothing | Confirm | Nothing | Nothing |

The columns are values of `evaluated_permission`. Client code executes for custom tool calls alone.

## Answers

A call's ID is the `id` of its tool-use event. Each answer points back to it through a field that depends on the event type.

| Event | Field holding the call ID |
|---|---|
| `user.custom_tool_result` | `custom_tool_use_id` |
| `agent.mcp_tool_result` | `mcp_tool_use_id` |
| `agent.tool_result` | `tool_use_id` |
| `user.tool_result` | `tool_use_id` |
| `user.tool_confirmation` | `tool_use_id`, for all three kinds of call |

A custom tool call with `ask` therefore uses two field names: `tool_use_id` in its confirmation and `custom_tool_use_id` in its result.

## Output and status

| Event | Client action | Turn over? |
|---|---|---|
| `agent.message` | Print the `text` blocks | No |
| `session.error` | Print `event.error.message` | No; scripts that call tools can stay open |
| `session.status_idle` with `stop_reason.type` `requires_action` | Keep reading | No |
| `session.status_idle` with another stop reason | Stop reading | Yes |
| `session.status_terminated` | Stop reading | Yes |

On any idle that carries `stop_details`, the client also prints `stop_details.type` as an early stop; a refusal is one example.